**Retrieving an agent with AWS credentials**

A developer with an AWS access key ID, secret access key and session token passes the first two to curl's `--user` option and the third in `x-amz-security-token`. The `--aws-sigv4` option signs the request, and `anthropic-workspace-id` names the workspace.

```bash
curl https://aws-external-anthropic.$AWS_REGION.api.aws/v1/agents/$AGENT_ID \
    --aws-sigv4 "aws:amz:$AWS_REGION:aws-external-anthropic" \
    --user "$AWS_ACCESS_KEY_ID:$AWS_SECRET_ACCESS_KEY" \
    -H "x-amz-security-token: $AWS_SESSION_TOKEN" \
    -H "anthropic-workspace-id: $ANTHROPIC_AWS_WORKSPACE_ID" \
    -H 'anthropic-version: 2026-10-21' \
    -H 'anthropic-beta: managed-agents-2026-04-01'
```

This is the Claude Platform on AWS form of Get Agent, the beta Managed Agents endpoint.